Forward compatibility in the Anthropic Rust SDK, which is in beta, means that you can use Claude API features the SDK has no types or methods for. Three tools provide it:

| What the SDK lacks | What to use |
| --- | --- |
| A typed request parameter | `extra_field()` on the params |
| A typed response field | `serde_json::to_value(&message)?`, from the `serde_json` crate |
| A method for an endpoint | `get()`, `post()` and the client's other HTTP methods |

The first tool sends a value, the second reads one, and the third calls a path directly.